**Running `helm template` from the values directory for an MCP tunnel**

`helm template` turns the Claude Enterprise MCP tunnel chart into a file for `kubectl apply` or Kustomize installs. Run it in the directory that holds `values.yaml`, with the chart version and digest you verified:

```bash
helm template mcp-tunnel \
  oci://us-docker.pkg.dev/anthropic-public-registry/charts/tunnel:<chart-version>@<chart-digest> \
  -n mcp-tunnel \
  -f values.yaml > rendered.yaml
```

Deploy the output with `kubectl apply -f rendered.yaml`, or use Kustomize.